Samir administers developer machines for a logistics company with a mix of Macs, Linux workstations and Windows laptops. He has been emailing the company coding standards to engineers and asking them to paste the text into their assistant.

Claude Code offers a managed policy CLAUDE.md for this. It holds organization-wide instructions managed by IT or DevOps and applies to all users in the organization. Typical contents are company coding standards, security policies and compliance requirements. The location depends on the operating system:

* macOS: `/Library/Application Support/ClaudeCode/CLAUDE.md`
* Linux and WSL: `/etc/claude-code/CLAUDE.md`
* Windows: `C:\Program Files\ClaudeCode\CLAUDE.md`

Samir places the standards at the matching path on each machine. The managed policy file is the broadest scope and loads first. Like any CLAUDE.md, it is context for Claude, not enforced configuration.